Access Transparency becomes a permanent feature of a workspace that a company on Claude Platform creates for a customer-held bucket, so review that change before going ahead. It is one of the things that Enterprise Frontier Safeguards (EFS) changes about a workspace. In the Claude Console, the step that triggers it is creating the workspace from platform.claude.com/settings/workspaces with **Enterprise Frontier Safeguards** selected.